Price / MTok, the base price per million input and output tokens, orders four Claude models from most to least expensive:

1. Claude Fable 5.2: $8 / $40
2. Claude Opus 5.6: $4 / $20
3. Claude Sonnet 5.6: $2 / $10
4. Claude Haiku 5.5: from $0.10 / $0.50

Each of the four has a 1M-token context window and a 128K max output on the synchronous Messages API.